**Our backend is .NET. Do we have to hand-roll HTTP calls to Claude?**

*My team lead assumes Anthropic has nothing for C#, so he wants me to write our own wrapper around the Claude API. Before I spend a week on that, is he right?*

He isn't. The Anthropic C# SDK gives C# applications convenient access to the Claude API, and it also offers `IChatClient` integration for .NET applications. The package is published on NuGet under the name `Anthropic`. Add it to your project from the command line:

```bash
dotnet add package Anthropic
```

Check one prerequisite first: the library requires .NET Standard 2.0 or later, so confirm that your project's target framework meets that before you install.